**Say I make an animated explainer with Claude Motion and then notice that a figure is wrong, or a caption goes by too fast. Am I stuck with it?**

You can change it. An animation from Claude Motion is code, and for that reason any word, number, or timing in it stays editable. The wrong figure is a number and the caption's pace is a matter of timing, so both fall within what you can edit. This follows from how the feature works: Claude Motion, announced in beta on October 8, 2026, animates text, charts, shapes, and images by writing code instead of calling a video generation model.